**The Scorecards tab: what an analysis shows in the Claude Console**

The Scorecards tab of the research-desk workshop app, from Anthropic's cwc-workshops repository, analyzes a ticker such as `NVDA` when the user clicks **Analyze**. Opening the session link in the Claude Console reveals three things. The specialist agents appear as threads. The outcome kickoff is visible along with the grader's `span.outcome_evaluation_*` events. The agent also writes `scorecard.json` plus a memory note, and for NVDA that note appears in the Memory tab under `/companies/NVDA/`.